A solar installer's quoting tool needs a hosted place for Claude to work, and its PHP deployment script must record a reference to that place for later runs. The developer is unsure what to pass in and what comes back.

Claude Managed Agents calls this an environment. In the PHP SDK, `$client->beta->environments->create` takes two named arguments: `name`, a label such as `'my-dev-env'`, and `config`, an associative array. The result is an object whose `id` has the form `env_...`.

```php
$environment = $client->beta->environments->create(
    name: 'my-dev-env',
    config: ['type' => 'cloud', 'networking' => ['type' => 'limited', 'allow_package_managers' => true, 'allow_mcp_servers' => true]],
);
echo "Environment ID: {$environment->id}\n"; // env_...
```

The script saves that ID, and a session (one run of an agent) receives it as `environmentID`. In-code creation suits programmatic provisioning; otherwise Anthropic recommends version-controlled environment files synced with `ant apply`.